`disable_parallel_tool_use: true`, placed in the `tool_choice` field of a Claude API request, ensures that Claude uses at most one tool. Anthropic introduced the option on October 3, 2024, as a way to disable parallel tool use. The guarantee is an upper bound of one tool.

```
disable_parallel_tool_use: true
```

The line above belongs inside `tool_choice`.